### Replying to a review case is its own permission

*Chatty question, sorry! On Claude Platform on AWS my role can already open compliance review cases, so I expected it could answer them too. What else does it need? And while I'm here, what guards the activities endpoint?*

Answering takes a different IAM action from reading. `POST /v1/compliance/review/cases/{id}/respond` is authorized by `RespondToAccountComplianceReviewCase`, whereas opening a case uses `RevealAccountComplianceReviewCases`. The activities endpoint, `GET /v1/compliance/activities`, has its own action, `ListComplianceActivities`. With the service prefix they are written like this:

```text
aws-external-anthropic:RespondToAccountComplianceReviewCase
aws-external-anthropic:ListComplianceActivities
```

In CloudTrail both count as Management events (control-plane operations), even though one is a `POST` and the other is a `GET`.